On powder mornings, a ski resort's iPhone app gets flooded with questions about which runs suit beginners. Its developer has drafted two separate handlers, one for HTTP 429 (rate limit) and one for HTTP 529 (overloaded), and is hunting for the status code to branch on.

One handler is enough. The app talks to Claude through Claude for Foundation Models, the Swift package (in beta, for iOS, macOS, visionOS and watchOS 27 betas) that plugs Claude into Apple's Foundation Models framework. The package surfaces both HTTP 429 and HTTP 529 as the same case, `LanguageModelError.rateLimited`.

Apps commonly respond to `.rateLimited` in one of three ways: they answer that turn with `SystemLanguageModel`, Apple's on-device model; they queue the request; or they give the user a way to retry. The fallback is easy to wire up because both models use the same `LanguageModelSession` API.